Before approving a new tool for the facilities team, an operations lead at a housing company wants an inventory of what will actually be added to Claude. A colleague has asked for the add-on that answers questions about their UpHome buildings.

The listing for UpHome Control, a read-only plugin in the Claude plugin marketplace for UpHome customers in the European Union, names three components:

- The Uphome Control connector, which connects to `ai.up.homes`.
- The `control` skill, which explains how to answer questions about UpHome projects, buildings, apartments, controllers, heating zones and meters with the connector, and how to connect it.
- The `/project-health` command, which gives a weekly health report for one UpHome project.

His inventory therefore has three lines: one connector, one skill and one command.